Each **Recent errors** entry in Claude Enterprise Inference hooks describes one failed check involving your AI security server: when it happened, its error type, and its category. `webhook_error` points to your endpoint or the connection to it, while `relay_error` points to a failure inside Anthropic's systems. For `DlpWebhookStatusError`, the entry can add the HTTP status your server returned and the request body's size, for example `HTTP 413` · `1.3 MB`. Request content and the endpoint URL never appear. The list holds the latest 10 failures and clears an hour after the last one.